**Worked example: ending one user's access from Python after a token leak**

An app that uses Sign in with Claude (a Beta Service) discovers that one user's token has leaked. The team decides to end that user's sign-in connection, the lasting link between the app and the user's Claude account. They post the user's newest refresh token to the revocation endpoint in Python with `httpx`, adding the client ID and a client assertion as client authentication.

```python
import os
from pathlib import Path

import httpx

assertion_file = Path(os.environ["CLIENT_ASSERTION_FILE"])

response = httpx.post(
    "https://auth.claude.com/v1/oauth/revoke",
    json={
        "token": os.environ["USER_REFRESH_TOKEN"],
        "client_id": "clid_01ABcDeFgHiJkLmNoPqRsTuV",
        "client_assertion_type": "urn:ietf:params:oauth:client-assertion-type:jwt-bearer",
        "client_assertion": assertion_file.read_text().strip(),
    },
    timeout=10,
)
if not response.is_success:
    try:
        error = response.json().get("error")
    except ValueError:
        error = None
    code = error if isinstance(error, str) else ""
    raise RuntimeError(f"Revoke failed: {response.status_code} {code}")

print(response.json()["revoked_connection_ids"])
```

The failure branch raises only the HTTP status and the `error` code, so the response body never reaches the logs. On success the body names the connection that ended:

```json
{
  "revoked_connection_ids": ["ocon_01HV9Z"]
}
```

Access then winds down in stages. The refresh token is dead immediately. The access token stops working within a few minutes. An ID token that was already issued remains valid until its expiry, 10 minutes after issue.

The user is not locked out by any of this. Their `sub`, the identifier claim in the ID token, stays the same, and they can sign in again. Had the team wanted to keep the user out, they would have blocked that `sub` in their own app.